**I've got our sales and budget numbers and want Claude to show them as a proper chart instead of a wall of text. Which part of Zebra BI handles that?**

Look at `chart-from-data`, one of the skills in the Zebra BI plugin for Claude. It takes business figures and displays them as an interactive Zebra BI chart or table in the IBCS style, and it does so through a tool named `render_visual`. The skill is intended for moments when findings from business data are being presented, with sales, costs, budgets and KPIs given as examples. Your sales and budget figures fall squarely within that list.